**Since the token holds Claude's place, can I rebuild the next request however I like, maybe with a trimmed body?**

No. A resuming request in Resumable Messages (Claude API beta, header `resumption-2026-10-08`) is the original request sent again, and you may change only the fields that the feature allows to change. On top of that you add the turn's complete blocks in one `assistant` message and the paused response's token in `resumption.token`. Two details are easy to get wrong. First, when the complete blocks include a `tool_use` block, which is a call to one of your client tools, send it back without a `tool_result`. Second, if a response of the turn returned a `container`, send its container ID as well.